**Design note: where decisions come from in a latency run**

The claude-api skill's `latency-optimize` workflow has an agent shorten the wait per completed task in a Claude API application. Some choices belong to the user, such as the cost limit or which result to apply. This note records how those choices reach the user.

*Normal channel.* The agent writes its findings in the reply first and then calls the `AskUserQuestion` tool, rather than asking in free-text prose. A single call holds all the decisions needed at that point. Each question offers two to four concrete options, with the recommendation listed first and labelled "(Recommended)"; the restrictions questions asked in a first reply use "(Default)" instead. The agent writes no "Other" choice, since the tool appends a free-text option automatically.

*Fallback channel.* The tool is not guaranteed to exist. In headless runs it can be missing, so the workflow cannot depend on it. Without it, the agent asks one short question at a time. If the user said not to wait, the agent states its assumption and carries on.

*What the user sees before choosing.* Latency has a sibling concern, spend, which the skill's `cost-optimize` workflow (`shared/cost-optimization.md`) handles. A user who cares about both gets a latency column and a cost column in every table, which puts the two sides of the choice next to each other. Those tables go in a report file when the work produces one, while the chat message stays short: the wait before and after in seconds, what it cost in quality or dollars, and a path or link to open.